lua-lsp, the Lua language server plugin for Claude Code in Anthropic's anthropics/claude-plugins-official repository, supports files that have the `.lua` extension. Its README has a "Supported Extensions" heading, and `.lua` is the one entry listed under it. The plugin's stated job is to provide code intelligence and diagnostics, and `.lua` files are the file type it names for that work.